When a project needs the highest capability available on Claude Platform, the place to start is Anthropic's most capable model open to all customers. Picture an agent that researches a question over many steps, keeps working for hours, and hands back a completed spreadsheet, deck, or document. That is demanding reasoning and long-horizon agentic work, and the model built for it is Claude Fable 5.2, whose model ID is `claude-fable-5-2`.